To catch approval requests quickly, a developer of a school field-trip planner wonders whether she must watch every helper agent separately. Her coordinating agent delegates bus charters to a helper, and charters need a human decision.

For spotting requests, the primary thread's stream is enough. In Claude Managed Agents with async tools (beta, header `managed-agents-2026-04-01`), a subagent's call that waits on the developer reaches the primary thread's stream immediately.

Results are routed differently. A result that the server writes for that call appears on the subagent's stream, so showing what became of a charter means reading that stream. Error results are a partial exception: if the server closes the call or she denies it, the primary thread's stream also gets a copy, though it might not when the subagent's thread is archived.